**I'm new to the claude-for-legal privacy plugin. What actually happens when I change from one matter to another, and what if I mistype the name?**

You change matters with `/privacy-legal:matter-workspace switch <slug>`, where the slug is the matter's lowercase, hyphenated folder name, such as `acme-msa-2026`. The privacy-legal plugin's matter-workspace skill first confirms that `matters/<slug>/matter.md` exists. If it does not, the skill offers `/privacy-legal:matter-workspace new <slug>` so that you can create the matter. When the file is there, it edits the `Active matter:` line in the practice-level CLAUDE.md, the plugin's practice profile, so that it reads `Active matter: <slug>`. Finally it shows you the matter.md summary, which lets you confirm that you are on the right matter.